Troubleshooting a self-hosted Claude Managed Agents container whose worker complains about a missing environment key starts with the tooling version and the secret. Running on the per-session secret alone needs Python SDK 1.5.0, TypeScript SDK 0.125.0, Go SDK 1.72.0 or `ant` CLI 1.32.0 or later, and the orchestrator must have injected `work.secret` as `ANTHROPIC_WORK_SECRET`. Resist doing what the message asks: a container given `ANTHROPIC_ENVIRONMENT_KEY` gains access to all of the environment's sessions.